At a puzzle-magazine publisher, a developer wants the reader-facing hint bot to stop re-uploading long chats. Before changing anything, she asks whether one app adopting server-held conversations alters the terms for every other Claude feature that the company uses.

It does not. The feature she wants is message threads, a Claude Platform beta in which the API keeps a conversation for a short time and later turns send only new messages. An organization can use threads without affecting its use of other features that are eligible for zero data retention (ZDR). The thread requests themselves, `/v1/messages` with `thread`, are not ZDR eligible: a thread's conversation, system prompt and tools are held in encrypted memory and deleted no more than 1 hour after last use.

She can add `thread` and the beta header `message-threads-2026-08-12` to the hint bot's requests and leave the other apps untouched.